Compaction, the summarizing of a long conversation so that work can continue in a new context window, goes well on Claude Fable 5.1 when the model is told explicitly what the summary must retain. Whether a developer needs to supply that direction depends on where compaction happens. Server-side compaction already does it. A custom summarization instruction is meant for applications that compact on the client side.